**Could my agent read files and chat with the user while a remote job is in flight?**

Yes, if the remote job's call is async. On the Claude Messages API, an ordinary tool call gets a single result, and the conversation is stopped until it arrives. An async call gets more than one: an early `tool_result` with `status: "running"`, and the outcome afterward. Because the early result has already answered the call, the conversation can move on.

In that gap, a supported model such as Claude Sonnet 5.5 can do three kinds of things. It can call your other tools, like a file reader. It can let the user know what's happening. It can also reply to the next message that the user sends.